An image has to trust your forward proxy's certificate authority (CA) once that proxy intercepts TLS and inspects the image's connections. In an MCP tunnel for Claude Enterprise, only two images can be affected. Inspected connections from the tunnel client concern `tunnel-client`. Inspected requests from the setup component concern the image that also runs the stack's own proxy, `mcp-proxy`, and its name is `tunnel-gateway`.